Turning what has been discussed with Claude into a Zoom whiteboard, building a whiteboard from a Mermaid script, and pulling up a list of existing whiteboards or a particular one on demand can all be done inside a Claude conversation. These abilities come from one Claude marketplace plugin, Zoom Whiteboard for Claude, whose role is to carry Zoom's whiteboard collaboration into the chat and draw on the conversational context when it creates new boards.